**Q: We're dropping one of our MCP servers completely. How do I make sure nobody gets it in the Claude add-in for Excel and Word, or in Claude Desktop?**

Remove the server in the Enterprise Admin Console. For an organization that manages Claude for Microsoft 365 from the console, deleting an MCP (Model Context Protocol) server there withholds it from every member in both places: the Office add-in and Claude Desktop. These servers are listed under "Managed MCP servers" on the Connectors page under Desktop 3P. A change usually reaches an add-in that's online within about 10 minutes, and if it doesn't, ask the member to restart the Office app. Console settings apply only to members who sign in to your organization.